**The `project_ids[]` filter on the Compliance API chats list**

`project_ids[]` is a query filter on `GET /v1/compliance/apps/chats` in the Claude Compliance API, used to list the chats of a project. It cannot stand alone: the request must also carry at least one `user_ids[]` value.

```text
GET /v1/compliance/apps/chats?user_ids[]={user_id}&project_ids[]={project_id}
```

The user IDs for that parameter can be enumerated through the List organization users endpoint.